The cost report for a space-news digest never quite matches the bill. Its developer multiplies tokens by the model's price and stops there, although every digest has Claude look up fresh stories with this Python SDK request:

```python
client = anthropic.Anthropic()
response = client.messages.create(
    model="claude-opus-5-6",
    max_tokens=4096,
    tools=[{"type": "web_search_20260209", "name": "web_search"}],
    messages=[{"role": "user", "content": "What is the latest on the Mars rover?"}],
)
```

Web search is a server tool on the Claude API, meaning that Anthropic runs it. Some server tools add usage-based charges on top of tokens, and web search is one of them: it charges per search performed. Her report needs a separate item for searches. The code execution tool, which runs Python and Bash in a sandboxed container, also has usage-based charges, so adding it for data analysis would require another item. Each tool's usage and pricing documentation gives its rates.